**Seeing what a Claude Code hook runs and where it comes from**

To trace a hook back to the settings file path or plugin name that defines it, and to read the complete text of what it executes, Claude Code offers a browser in terminal sessions. The browser is read-only, so it lets you inspect hooks but not change them. It can also list the whole set of hook events, including events with nothing configured, through the `All events` option at the bottom of the list. You open it by typing `/hooks`.